**Someone on my team edited a Claude Data dashboard and I liked it better before. Can I tell who touched it, and can I get the old one back?**

Both are possible through tracked changes, a feature of Claude Data, the product formerly named Claude Dashboards. Tracked changes show who edited what, which answers the question of who altered the dashboard. They also let you go back to an earlier version, so you can return to the one you preferred. Anthropic added tracked changes in the release that made Claude Data generally available.